To see whether a Claude Code self-hosted orchestrator's polling works at the moment, you need a value that follows only the last poll. A single failure of any type turns that value to `0`, and a successful most recent poll shows as `1`. The series is `claude_code_self_hosted_orchestrator_connected`, served by the process that launches runners for queued sessions in self-hosted environments (public beta, Team and Enterprise plans). An alert expression for a disconnected orchestrator looks like this:

```
claude_code_self_hosted_orchestrator_connected == 0
```